Tool combinations on Claude Platform are groups of Anthropic-provided tools declared together in a single `tools` array of a Claude API request. The tools are designed to cooperate, and the common patterns join two complementary stages of a workflow: one tool gathers or discovers material, and a second tool processes it or acts on it. Web search with code execution is one such pattern, and the text editor with bash is another. Anthropic presents these pairings as starting points rather than prescriptions, so a developer can mix them to suit the task.